**Wrapping a tool's answer for Claude, layer by layer**

A library tool in Go has a sentence to report back to Claude. With the Anthropic Go SDK's beta tool runner, the sentence is set as `Text` on an `anthropic.BetaTextBlockParam`, a pointer to that block is set as `OfText`, and `nil` fills the error slot:

```go
return anthropic.BetaToolResultBlockParamContentUnion{
    OfText: &anthropic.BetaTextBlockParam{Text: fmt.Sprintf("Book %s is on the shelf", input.ISBN)},
}, nil
```

Here `input` is the typed struct that the handler receives after its `context.Context`. Handlers given to `toolrunner.NewBetaToolFromJSONSchema` must return this pair, `(anthropic.BetaToolResultBlockParamContentUnion, error)`.